**Q: New to Claude Code here. I typed `claude --worktree feature-auth` in my project folder and got `Can only use --worktree in a git repository`. Is the flag broken?**

The flag works; the error describes the folder you ran it in. Claude Code prints it when two things are true together: the directory where you passed `--worktree` isn't a git checkout, and no `WorktreeCreate` hook is active.

A worktree is a separate working directory with its own files and branch, and Claude Code uses git to create one by default. A `WorktreeCreate` hook is configuration in `settings.json` that replaces the git logic with your own creation command, for systems such as SVN, Perforce or Mercurial. Your folder currently has neither a git checkout nor that hook.